**Q: Image and table tools in Claude's Miro connector: what are they called?**

The Miro connector, which connects Claude to Miro boards and is listed on the claude.com marketplace, has three tools in each group. For images, the names are `image_get_data`, `image_get_upload_url` and `image_get_url`. For tables, the names are `table_create`, `table_list_rows` and `table_sync_rows`.

```
image_get_data
image_get_upload_url
image_get_url
table_create
table_list_rows
table_sync_rows
```

Images and tables are both among the elements that the listing says Claude can use when it builds a new Miro board or lays out research findings on one.